`user_profile_id`, found on each entry of a Safety Case's `transcripts`, is `null` in Anthropic's beta Safety Cases API (Compliance API) under two conditions: there is none, or the message is more than 28 days old. A Safety Case file, which Anthropic can write to a bucket in your cloud account, leaves the key out when there is none. `status.reason` differs too. The API always provides it on a closed Safety Case, while in the file it can be `null`.